Grace, a product manager, has been marking test replies from her team's Claude API feature with labels such as "nice," "meh" and "hmm." The engineers say they cannot calculate anything from those.

A prompt evaluation workflow uses a grader for this job, a step that looks at each question with Claude's answer and assigns a number. The scale typically runs from 1 to 10. A 10 represents a perfect answer, and lower scores show there is room for improvement. In Claude Academy's illustration, the reply to "What's 2+2?" might earn a 10, the reply to "How far away is the Moon?" a 9 for a very good answer, and the reply to "How do I make oatmeal?" a 4, meaning it needs improvement. Numbers like these give Grace's team something to average and compare.